To keep background requests small, the developer of a used-bookstore inventory app trims the `scope` list on token renewals and drops `openid`. The responses stop identifying the user.

The app uses signing in with Claude, a Beta Service whose behavior can change. A refresh, which is a token request with `grant_type` set to `refresh_token`, returns an ID token only when its scopes include `openid`. The developer should keep `openid` in the narrower list, or leave out `scope` to get every approved scope that is still on for the app.

The ID token that comes back has fewer claims than one from a sign-in. It has the same `sub`, the stable identifier for the person's Claude account within this app, so account lookups still work. It has no `nonce`, `auth_time`, `email_verified`, or `amr`. Validation code must not check `nonce` on this token.